Kenji, a mobile developer, had just created a key in his documentation provider's dashboard and wondered where to put it so that his coding sessions would count against his own plan. For the Context7 plugin in Claude Code, maintained by Upstash, the key goes in an environment variable, exported before Claude Code is launched:

```bash
# e.g. in ~/.zshrc or ~/.bashrc
export CONTEXT7_API_KEY="your-api-key"
```

Nothing more needs wiring up, because the plugin's MCP server configuration picks up `CONTEXT7_API_KEY` automatically. One step is easy to miss: Claude Code must be restarted after the variable is set. Once he has restarted it, Kenji can verify usage in the Context7 dashboard at `context7.com/dashboard`. Without the key, the plugin connects anonymously and shares the anonymous rate limits.